**The Anthropic account team handles self-hosted environment issues**

Your Anthropic account team is the contact for reporting issues with Claude Code self-hosted environments. A self-hosted environment runs Claude Code cloud sessions on runners that an organization deploys inside its own network, and the feature is in public beta on Team and Enterprise plans. An operator who finds a problem with such an environment reports it by contacting that team.